**Several responses in my hillclimb run got cut off. Are those dragging the variant's average down?**

They aren't. Rows marked `status:truncated`, along with failed attempts recorded in `errors.jsonl`, are never included in the means. The `hillclimb/v2` `state.json` counts them in `Variant.errors`, and the report displays them as a "WARNING N not scored" badge on the variant. The object holds a total, a breakdown by error class, and a count of truncated rows:

```ts
errors?: { total: number, by_class: { [cls]: number }, truncated: number }
```

Look at `truncated` for your cut-off responses and at `by_class` to see how the failures divide among classes.